**Working on a change that spans more than one repository**

When a task touches two codebases, such as a service and its client, Claude Code in the Claude Desktop app can take both into one session. People on the Code tab's earlier layout find the repository control above the prompt box, where the **+** next to the repository already chosen brings in a further one. People on the current layout use the row below the prompt box, after a cloud environment has been selected. Either route relies on the multiple-repository support of cloud sessions.